A program that already holds its Claude API key as a string can pass it straight to the Anthropic Java SDK client, with no need to set the `ANTHROPIC_API_KEY` environment variable or the `anthropic.apiKey` system property. The key goes to the builder method `apiKey()`, between `AnthropicOkHttpClient.builder()` and `build()`. The value below is a placeholder for a real key.

```java
AnthropicClient client = AnthropicOkHttpClient.builder()
    .apiKey("my-anthropic-api-key")
    .build();
```